After cutting her Claude Agent SDK agent's Docker container off from the network, Noor finds that it can't resolve a hostname or call the weather service her farm-planning tool relies on. She is tempted to turn networking back on.

That failure is expected: with `--network none`, a DNS lookup or a direct connection to another host fails inside the container. To let code reach other hosts, she runs a proxy on the host and mounts its Unix socket into the container:

```bash
docker run \
  --network none \
  -v /var/run/proxy.sock:/var/run/proxy.sock:ro \
  agent-image
```

She can set up this proxy to enforce domain allowlists, inject credentials and log all traffic. The allowlist has a limit, since the agent can send data to any domain on it. Noor allows only the domains the agent needs.